`mcp_session.list_tools()` runs a single time, at startup, in a Python self-hosted sandbox worker that wraps an MCP (Model Context Protocol) server as custom tools for Claude Managed Agents (beta). The list it returns is the set of MCP tools the worker serves from then on. Wrapped tools are declared on the agent, with no runtime discovery, and the worker cannot add tools to a running session.

```python
await mcp_session.initialize()
listed = await mcp_session.list_tools()
mcp_tools = [async_mcp_tool(tool, mcp_session) for tool in listed.tools]
```